Subtitle lines from a film archive are checked one batch at a time. Each call to the Claude API opens with the same house rules and worked examples, then closes with the lines under review, which are never sent again. The developer needs to decide where the reusable part should end.

Prompt caching is a prefix match: a later request reuses bytes up to a breakpoint only if they are identical. The breakpoint therefore belongs at the end of the shared portion, set as an explicit `cache_control` marker on that block:

```json
"content": [
  {"type": "text", "text": "<rules and examples>", "cache_control": {"type": "ephemeral"}},
  {"type": "text", "text": "<subtitle lines for this call>"}
]
```

Automatic caching, the top-level `cache_control` field, is the wrong choice for this shape. It would place the breakpoint after the unique subtitle lines, and each call would pay to write content that nothing reads.